During incidents, an on-call engineer named Wen copies Datadog readings into Slack by hand so that Claude can comment on them. She would rather Claude looked at the monitoring system itself.

What she needs is a Claude Tag connector. Connectors define which systems Claude can reach and which credentials it uses for each one. GitHub, Drive, Datadog, and an organization's own APIs are examples.

Wen has to ask someone with the right role. An Owner or a Claude Tag admin sets connectors at `claude.ai/admin-settings/claude-tag`, on the **Claude's connectors** tab and in bundles under **Claude's access**. The other person who can help is a channel manager, who can set connectors for the channels assigned to them and does so from the channel's Configure page.